**Where to begin when an app records no requests**

Diffing consecutive requests and replaying conversations against the Claude API both depend on recorded traffic. They are how a team finds history edits that lose reasoning on Claude models with preserved thinking, such as Claude Sonnet 5.5, where a `thinking` block stays valid only while the conversation before it is unchanged. An application with no way to save what it sends has nothing to feed those measurements. In that case the migration's opening code change is to add request-body capture.